A furniture chain has two accounts with its service-ticket vendor, and its delivery-complaints agent should only read tickets from the live one. The developer needs to state both the permission and the account.

On Claude Managed Agents, a `wag` credential (workload authorization grants, a request-only beta on the Claude API that lets an agent call an MCP server as itself) has an optional field for each:

```json
{
  "type": "wag",
  "mcp_server_url": "https://mcp.example.com/mcp",
  "scope": "tickets:read",
  "aud_tenant": "acme-prod"
}
```

`scope` lists the OAuth scopes to request, separated by spaces. It is a request only, since the authorization server decides what to grant. Without `scope`, that server applies its default scope or refuses. `aud_tenant` is the identifier of the chain's account on the authorization server. It is set when the server requires one, typically because a customer holds several accounts there.